The board-minutes skill, from the corporate-legal plugin in Anthropic's claude-for-legal repository, has a set procedure for meetings with no materials. Claude is to ask the user for the agenda items verbally and go ahead with placeholders where discussion content would appear. The placeholder text is:

```
[PLACEHOLDER — summarize discussion here]
```

Each one has to be flagged clearly. The skill's instruction on the alternative is direct: "Do not fabricate discussion content."